After upgrading from Claude Code v2.1.310 to v2.1.321, Wen notices that her mod's mid-conversation edits to a system prompt section no longer seem to reach Claude. The mod still calls `$.ui.invalidate('prompt.section')` and returns the new `text` from its hook.

The behavior depends on the version. From v2.1.299 until v2.1.321, a running conversation got the changed text on the next turn. From v2.1.321, a `prompt.section` or `tool.describe` hook that leaves out `breakPromptCache: true` doesn't update the running conversation: for a section, or for a tool loaded upfront, Claude keeps reading the text saved with the conversation until a new conversation starts or a compaction happens.

Wen can accept that delay, or return `{ text, breakPromptCache: true }`. With the field, the text arrives on the next turn, and that turn is slower and more expensive because the prompt cache starts over.